**`permissions.blockReadsOutsideWorkingDirectories`**

Set to `true`, this Claude Code setting makes Claude's file tools refuse to read files outside your working directories. It changes a default of auto mode, the permission mode where a classifier model reviews actions in your place. Without the setting, Claude in auto mode reads files outside the working directories with no prompt. Files on network paths are the exception to that unprompted default.